Blank summaries have started to appear in a batch script that condenses true-crime documentary transcripts. The script has a list of backup models and an exception handler that should log failures, yet the log stays empty.

The script uses client-side fallback, the beta middleware in the Claude SDKs for the beta Messages methods. After a refusal, the middleware sends the original request to the next model in the list and continues until one model answers or the list ends. If every model declines, the call returns the last refusal, not an error. Nothing is raised in that case, so the exception handler never fires. The fix is to inspect the returned response, checking its stop reason for a refusal before saving the summary, and to treat that case explicitly, for instance by flagging the transcript for an editor.